**"Ask why" for Claude Code `/code-review` findings**

"Ask why" is the response to a finding from Claude Code's `/code-review` that seems off or that you can't verify. To do it, quote the finding back to Claude and ask it to check again. For a finding about a signup form's email validation, you would type:

```
You reported that isValidEmail doesn't trim spaces, but line 4 calls trim(). Check again and tell me whether the finding stands.
```